**Q: I clicked Accept on the admin consent link for Claude for Intune but got no confirmation. Where can I see whether it took?**

Verify it in the Microsoft Entra admin center:

1. Go to Enterprise applications.
2. Open "Claude for Intune (Public)".
3. Select Permissions.
4. On the "Admin consent" tab, look for "Microsoft Mobile Application Management".

If that entry is listed, consent for Claude for Intune (the managed Claude iOS app for Enterprise plan organizations on Microsoft Intune) is in place. If it's missing, select "Grant admin consent" on the same page. The browser may show only a blank page after "Accept", which is expected, so the Permissions page is where to confirm.